**Q: My router picks among Fable, Mythos, Opus, Sonnet and Haiku on the Claude API. Which versions in each family can I flag as able to change effort during a conversation?**

All five families are represented in the per-message effort beta, which sets a new effort level through a system message in the Messages API. Flag these ten:

- **Fable:** Claude Fable 5.2 and 5.1
- **Mythos:** Claude Mythos 5.2 and 5.1
- **Opus:** Claude Opus 5.6, 5.5 and 5
- **Sonnet:** Claude Sonnet 5.6 and 5.5
- **Haiku:** Claude Haiku 5.5

Key the flag on the version rather than the family, because Claude Fable 5 isn't supported and returns a 400 error. Requests need the `mid-conversation-output-config-2026-07-01` header. Claude Opus 5 and Haiku 5.5 also reject the change with `thinking: {"type": "disabled"}`, as does Sonnet 5.5 with `thinking: {"type": "between_tools"}`.